Sofia, a researcher writing analysis scripts, ran `/compact` in Claude Code to summarize a long conversation. She then saw the label `Referenced file` with the name of her plotting script and assumed that Claude still had the whole script in view.

The label means something narrower. After compaction, `Referenced file` with a file's name shows that Claude has only that file's path, not its contents.

On Claude Code v2.1.345 or later, compaction gives Claude the paths of up to five of the most recently modified files among those it read or edited. The paths let Claude read those files again. Before discussing specific lines, Sofia asks Claude to read the script again so its contents are back in the context window. Because the list stops at five, she names any other file that matters for the next step.